A business school lecturer is preparing a slide on how AI vendors describe accuracy gains between model generations. She has found a claim of doubled accuracy and needs to state correctly which model it describes and what it is measured against.

The claim appears in Anthropic's customer story about Perplexity, the conversational answer engine, and concerns Claude 3 Opus, one of the two models Perplexity offered to paid users. The story said Claude 3 Opus was 2x more accurate than Claude 2.1, so the baseline is that earlier Claude model. It made a separate statement about competing systems: Claude 3 Opus outperformed its peers on most of the common evaluation benchmarks for AI systems. Both statements are Anthropic's, and the lecturer should credit them that way.